Kwame maintains a tide-prediction dataset for small harbors and serves it over the web for free. Automated agents now query it often, and he would like each request to pay a small fee.

The Circle Skills plugin in the Claude marketplace includes a skill for this, accept-agent-payments. Its description says to use it when a developer wants to monetize an API, endpoint, service, model, dataset, tool or agent-facing resource. Kwame's case matches twice over, since he has both a dataset and an endpoint that agents call. The skill covers Circle pay-per-call payments in USDC, a stablecoin, and its description also names Gateway Nanopayments, x402 and HTTP 402. With Circle Skills added to Claude, accept-agent-payments is the skill meant for his request to charge per call.